Setting `CLAUDE_CONFIG_DIR` has a side effect in Claude Code v2.1.347 or later: instruction files in `~/.claude` can stop loading. Your existing `CLAUDE.md` keeps loading if you import it from the `CLAUDE.md` in the config directory. Add this line to `$CLAUDE_CONFIG_DIR/CLAUDE.md`:

```markdown
@~/.claude/CLAUDE.md
```

The `@` line is an import that points at the file still stored in `~/.claude`.